**Videos and device access in Claude Desktop artifacts**

Luis designs courses at a trade school. He wanted the artifacts that Claude builds for him in Claude Desktop to include an embedded demonstration video, and for one exercise he wanted an artifact to use a device. His administrator looked for the matching controls.

Claude Desktop v20.3155.1 (2026-12-24, which also covers 20.3155.0, published earlier that day) added two boolean managed configuration keys. `artifactsEmbeddedVideosEnabled` allows embedded videos in artifacts, and `artifactsDeviceAccessEnabled` allows artifacts to use devices. Those are the MDM names for plist or registry deployment. In JSON, for local-file or bootstrap remote configuration, both sit under `artifacts` with shorter names:

```json
{
  "artifacts": {
    "deviceAccessEnabled": true,
    "embeddedVideosEnabled": true
  }
}
```

The keys are separate, so the administrator can give each its own value.